**Can I hold on to a finished background summary and apply it a few turns later?**

*The compaction block came back, but I still have room in the context window, so I was thinking of sitting on it for a bit. Any downside?*

Don't delay it. With background compaction, the Claude API beta that writes a summary while the conversation continues, you should swap the compaction block into your history and send that swapped history on the very first request after the block arrives. The reason is thinking: doing so keeps valid the thinking produced in the turns that took place while the summary was being written. A practical pattern is to check for the result at the start of every turn and swap before sending that turn's request.